Amara's language-exchange site is entirely static files, and she would like to add video chat while keeping it that way. Her first idea is to put her Zoom credentials in the page's JavaScript and create access tokens in the browser.

That plan does not work with the Zoom Video SDK UI Toolkit, Zoom's pre-built video interface. The Zoom plugin for Claude marks server-side JWT generation as required. A JWT is the signed token the frontend passes to the toolkit to join a session, and signing it uses the Video SDK Secret, which the plugin's guide labels "NEVER expose!" Putting that secret in browser code would expose it. Amara therefore needs a backend, in Node.js, Python or any other language, with a JWT generation endpoint that holds the secret and generates session tokens for her frontend to request.